`user.tool_confirmation` and `user.custom_tool_result` both answer an `agent.custom_tool_use` event in Claude Managed Agents, yet they name their ID field differently. The confirmation, which approves or denies the call, uses `tool_use_id`. The result, which carries the tool's output, uses `custom_tool_use_id`. Each field receives the same value, the `id` of the call event. These are the two objects as passed in the `events` array of `client.beta.sessions.events.send` in the TypeScript SDK:

```typescript
{ type: "user.tool_confirmation", tool_use_id: event.id, result: "allow" }

{ type: "user.custom_tool_result", custom_tool_use_id: event.id,
  content: [{ type: "text", text: "All 42 tests passed." }] }
```